An ID that begins like `sesn_011CZx...` identifies a Claude Managed Agents (beta) session, and it is the key for finding that session's files. It should go to the Files API untouched, prefix included, because the API checks the prefix. The list parameter that accepts it is called `scope_id` (`?scope_id=<session_id>` over REST). In TypeScript, the ID comes straight from the object that `sessions.create()` returned:

```ts
client.beta.files.list({
  scope_id: session.id,
  betas: ["managed-agents-2026-04-01"],
});
```